# Worked Example: A Nightly Contract-Analysis Batch on Claude Opus 5.6

Suppose a batch job sends contracts to Claude Opus 5.5 each night and gets back long JSON reports through structured outputs, the feature that holds a response to a schema. Moving it to Claude Opus 5.6 takes four adjustments.

**Output length.** The job sends this beta header:

```text
output-300k-2026-03-24
```

For Claude Opus 5.5, the header lifts the output limit on batch requests. Claude Opus 5.6 is unaffected by it, so any request whose `max_tokens` exceeds the standard limit returns an error. The team lowers `max_tokens` to fit the standard limit.

**Schema vocabulary.** One field in the report schema is marked with `nullable`, which isn't part of JSON Schema. Claude Opus 5.6 answers most such keywords with a 400 error, under structured outputs and strict tool use alike, whether or not Claude Opus 5.5 tolerated them. The team removes the keyword and searches for others.

**Result handling.** The old code parsed every response as JSON immediately. A Claude Opus 5.6 response can, rarely, miss the schema and stop with `schema_enforcement_failed`, which Claude Opus 5.5 doesn't return. The new code reads the stop reason first and sends failures down a separate path. If the job ran on Amazon Bedrock, the mismatch would arrive as an error rather than as that stop reason.

**Depth of the reports.** Claude Opus 5.6 writes more concisely than Claude Opus 5.5, and in rare cases it is too terse for detailed work such as legal review. The team adds a prompt instruction asking for full detail and applies it in new conversations, which avoids editing earlier turns.